**I'm a CISO and short on time. I assume Parts I and II of Anthropic's Zero Trust for AI agents guide are the ones for me, and the rest goes to my engineers?**

That's how Anthropic divides it. In the guide "Zero Trust for AI agents," Parts I and II are aimed at CISOs and security leaders, and they supply the threat landscape and the compliance context. Parts III, IV, and V are implementation guidance for architects and engineers. A security leader can read the first two parts for context and pass the remaining three to the people who design and build the organization's agent deployments. Across the five parts, the guide shows how to apply Zero Trust to agentic deployments while addressing current threat vectors.